**Comparing the per-session sandbox options for self-hosted Claude Managed Agents. Who picks up the work in each, and who starts the sandbox?**

Those two jobs are what separate the three setups of this beta feature:

| Setup | Claims work | Launches the sandbox |
|---|---|---|
| Helm chart on Kubernetes | Anthropic's dispatcher | The dispatcher, as one pod per session on your cluster |
| Spawn script | The `ant` CLI | Your script, which the CLI calls, on any platform |
| SDK poller | Your own code | Your own code |

The amount that you write grows down the table. With the chart, Anthropic's dispatcher handles both steps. A spawn script leaves only the launch to you, and it isn't tied to Kubernetes. With the SDK poller, both steps are in your code.